A logistics software firm runs Claude in one Google Cloud project and is opening a second project for a new warehouse product. The engineers want the same Anthropic programs in both places and wonder whether the second project needs any action.

It does: the firm should add the project as a linked cloud account, meaning an AWS account, Google Cloud project, or Azure subscription that an organization has proved it administers. Claude Platform recommends linking in three situations:

* You use Claude through AWS, Google Cloud, or Microsoft Azure and want an Anthropic program to apply there.
* You start using Claude in another account, project, or subscription that needs the same programs.
* You send user profile IDs from Claude Models on Google Cloud (Google managed) or Amazon Bedrock.

The warehouse project matches the second situation.